**Is there an API for managing the people in a Claude Enterprise organization, or did I imagine that announcement?**

The announcement is real. On July 14, 2026, Anthropic posted a Claude changelog entry titled "Manage Claude Enterprise members with the Admin API." It described listing and looking up members, changing roles, sending invites, and managing groups by API. The entry was labeled Beta, and it said the feature was in beta for every Claude Enterprise organization. The account type given for the entry was Enterprise, and the product was Claude.